**What comes before EFS user profile approval?**

*I'm brand new to Enterprise Frontier Safeguards. We want one user profile for our whole application on Claude Platform. Is asking for approval the very first thing I do, or is there groundwork?*

Organization setup comes first. If you haven't yet set up your organization for Enterprise Frontier Safeguards (EFS), do that before working on the profile's approval, and carry out the workspace step of that setup in the Claude Console. The Console might ask about your end users when you create the workspace with EFS on or turn EFS on for it. If your application has no approved user profile yet, whether that question appears determines your next step toward getting one.